The environment is the Claude Managed Agents (beta) concept that configures where sessions, the running agent instances, do their work. It takes one of two forms. An Anthropic-managed cloud sandbox is secure and comes with preinstalled packages and network access. A self-hosted sandbox runs on the developer's own infrastructure instead. Creating an environment is the second step of the workflow, after creating an agent and before starting a session.